Shop owners moving their product catalog to a new storefront watch an activity feed while a migration agent works. On Claude Fable 5.1, the feed stays nearly empty through a long turn of tool calls (the export, convert and upload actions Claude requests), and some owners assume the job has frozen. The agent's prompt still contains an old line: "Work quietly and report only when finished."

Claude Fable 5.1 tends to write few progress updates during long tool-calling turns. The fix has two steps, in order. First, remove any instruction that holds updates back, such as that old line. Second, ask for updates explicitly, for instance:

```text
While you work, post short progress updates for the shop owner: what you just
finished and what comes next.
```

The Claude Fable 5.1 prompting guide covers this under "Ask for user-facing progress updates".